**Why merge queue commits pass the Claude Approvals check**

A GitHub merge queue creates commits of its own, and a passing Claude Approvals check on one of them doesn't mean the policy was tested against that commit. No evaluation happens there: the commit is normally just marked as passed. You can recognize this case by the check's title, **Stamped for merge queue**. When the pull request's last evaluation happened in observe mode, expect a neutral result instead, which GitHub also counts as passing.